Priya's fintech team uses Claude Platform on AWS. She copied a colleague's token-report command, which points at `api.anthropic.com` with a Bearer key, and realized that her shell holds AWS credentials instead.

On Claude Platform on AWS, the beta endpoint Get Token Usage By Dimension lives on a regional host, and the request is signed with AWS SigV4 in place of a Bearer key:

```bash
curl -G https://aws-external-anthropic.$AWS_REGION.api.aws/v1/organizations/analytics/usage \
    -H 'anthropic-version: 2026-10-21' \
    -H 'anthropic-beta: analytics-usage-cost-2026-08-24' \
    --aws-sigv4 "aws:amz:$AWS_REGION:aws-external-anthropic" \
    --user "$AWS_ACCESS_KEY_ID:$AWS_SECRET_ACCESS_KEY" \
    -H "x-amz-security-token: $AWS_SESSION_TOKEN" \
    -H "anthropic-workspace-id: $ANTHROPIC_AWS_WORKSPACE_ID" \
    -d 'starting_at=2026-09-01T00:00:00Z'
```

The region appears twice, once in the hostname and once in the `--aws-sigv4` string. The access key ID and secret go in `--user`, joined by a colon, and the session token goes in the `x-amz-security-token` header. The endpoint is not available to organizations with HIPAA readiness enabled.